Pre-warming requests serve as keep-alives for Claude's prompt cache and are built from the request sent last. Set `max_tokens` to 0, remove `stream` if present, and leave every byte of the prefix unchanged. Send the original headers along with the body: if the original `anthropic-beta` header is missing, beta-gated fields in the replayed body are rejected. The call refreshes the cache's lifetime, returns no output, and is billed at little more than the cache read.